A finance lead at a young startup keeps getting questions from the founders: who owns what, which equity grants have gone out, what the last valuation said, and how the money would be split in a sale. She wonders whether a Claude add-on exists for this kind of lookup.

The Claude plugin marketplace lists one called Carta Cap Table, at claude.com/marketplace/plugins/carta-cap-table. A cap table is the record of a company's ownership. The listing describes the plugin as "skills and hooks for querying cap tables, grants, SAFEs, 409A valuations, financing rounds, and more." A second description on the same page adds waterfall scenarios. Those topics line up with her founders' questions: ownership, grants, valuations and payout order.

To try it, she can open the Carta Cap Table listing, which has an install option and a "View source" link to the plugin's source.